**Splitting by model is enough to work out per-token rates from Claude's org analytics, right? A model is a model.**

Model alone is too coarse. To derive realized rates (cost divided by tokens) from the Usage and Cost Analytics API, group both reads by `model` and `service_tier`:

```
GET /v1/organizations/analytics/cost   group_by[]=model  group_by[]=service_tier
GET /v1/organizations/analytics/usage  group_by[]=model  group_by[]=service_tier
```

Three more dimensions join that list wherever prices differ by them: `context_window`, `speed` and `inference_geo`. When one of them affects the price of your traffic, add it to both requests, since the cost rows and the usage rows have to line up before you divide. The `/cost` read also takes `token_type`, which names the token count that each amount is divided by.